Aiko maintains her consultancy's catalog of add-ons and checks it by eye before each release. Sometimes the catalog reaches her as a packaged archive and sometimes it lives in a repository, and she wants an automated check for both forms.

The Anthropic TypeScript SDK has two methods for validating a plugin marketplace, one for each form, on the SDK client `client`:

```ts
await client.organization.pluginMarketplaces.validateArchive({ ...params });
await client.organization.pluginMarketplaces.validateRepository({ ...params });
```

`validateArchive` sends POST /v1/organizations/plugin_marketplaces/validate_archive, and `validateRepository` sends POST /v1/organizations/plugin_marketplaces/validate_repository. Each returns a `PluginMarketplaceValidationReport`, so Aiko can handle both results with the same code. Neither method takes a marketplace ID as a separate argument; each takes only a params object.